A crossword publisher's editor types "try another theme" to a puzzle-drafting agent on Claude Managed Agents and gets an error. The developer's retry loop resends the text five times, and every request comes back as a 400.

The session had paused at its budget, the spending cap set on it. In that state the latest `session.status_idle` event in the session's event list carries the `stop_reason` `budget_reached`, and further `user.message` events return a 400. Resending cannot wake the session. It resumes only when its budget is changed or removed.

The fix belongs in the handler for the `session.status_idled` webhook. List the session's events and check `stop_reason` there, because the session object lacks that field. If the value is `budget_reached`, disable the editor's message box and offer a way to change or remove the budget. A budget amount is in cents, so "500" is $5.